`org_member_avatar_removed` is a compliance activity type returned by the Claude Compliance API endpoint `GET /v1/compliance/activities`. It records that an administrator removed another member's profile picture. The string field `user_id` holds the tagged ID of the member whose profile picture was removed. The record also has an `actor` object, along with the optional fields `type`, `id`, `created_at`, `organization_id` and `organization_uuid`.